An ad-ops developer wants some checks to apply only to email placements or self-serve advertisers, and she has been asking a model to guess the placement from the creative. Her platform knows these facts before any review starts.

The Claude Cookbook guide "Content policy enforcement with Claude" (published August 13, 2026) puts such placement facts in a context schema, a second and smaller schema beside the extraction schema. Her code passes the values in when it asks for a verdict, and nothing is extracted for them. In the guide's fictional ad-creative example, `data/ad_creatives/context.json` holds four facts. The Python notebook prints them as:

```json
{
  "country": "string",
  "state": ["string", "null"],
  "channel": ["display", "social", "video", "email"],
  "advertiser_tier": ["managed", "self_serve"]
}
```

A rule's `scope`, the condition saying where it applies, can test any of these. The example data is synthetic and does not represent real advertising requirements.